From his terminal, a site reliability engineer named Owen hands off a task in a checkout cloned from his company's GitHub Enterprise Server (GHES) instance:

```bash
claude --cloud "Add retry logic to the payment webhook handler"
```

The command fails with a clone error. Claude Code detects the GHES host from the git remote and routes the cloud session through the organization's configured instance, so the checks belong to an Owner of the Claude organization.

Owen asks the Owner to confirm two things. One is that admin setup, the one-time connection of the GHES instance, is complete and that its GitHub App is installed on the repository he is working in. The other is that the hostname in **Organization settings > Git providers** matches the hostname in his git remote. GHES support requires a Team or Enterprise plan.